A bucket that serves one customer of a company needs one more value in its Enterprise Frontier Safeguards (EFS) deploy command than an ordinary one: that customer's user profile ID, placed at the very end as `UserProfileId`.

```
aws cloudformation deploy --stack-name anthropic-storage-<RoleDigest value> --region us-east-1 --template-file <this file> --capabilities CAPABILITY_NAMED_IAM --parameter-overrides OrganizationId=... BucketName=... RoleDigest=... UserProfileId=<user profile ID>
```

Here `<this file>` means the CloudFormation template from the Claude Console. Keep `--region us-east-1` unless the Console displays a different region. "Test setup", the Console's check of the bucket, fails for any region other than the one entered in the Console.